**Our gateway won't pass the beta setting, so I'm cleaning up a Claude conversation manually. Which blocks go and which stay?**

For the Claude API's 400 "bound to a different conversation" error on a model with preserved thinking, such as `claude-haiku-5-5`, work from the position in the message, for example `messages.1.content.0`.

1. Remove that block plus every `thinking` and `redacted_thinking` block after it. Deleting only the named one makes the same error point at the next invalid block.
2. If the history contains `role: "system"` messages, or two messages of the same role in a row, remove every `thinking` and `redacted_thinking` block instead.
3. Keep all other blocks and send the request again.

Don't restore the removed blocks afterward.